Code review agents are a team of agents that Claude can dispatch when a pull request (PR) opens, one of the workflows described by Anthropic's Claude Code team. Each agent focuses on a different concern, such as logic errors, security issues or performance regressions, and the agents post inline comments. Anthropic built this for its own engineers first, because code output per engineer had increased significantly and reviews were the bottleneck.